The baseline curve for a multimodel strategy on the Claude Platform comes from a single model. Take a sample of your real traffic and run it at two or three levels of the effort parameter, which governs thinking, tool calling and self-verification. Keep each level in a separate session, since a mid-session change to top-level effort invalidates the prompt cache. Plotting score against cost gives the curve, and a design with a second model, such as an advisor or an orchestrator, has to beat it.